**Showing that the agent remembers across sessions**

A solutions architect is demonstrating the `docker-memory/` self-hosted sandbox demo from anthropics/claude-quickstarts. A colleague doubts that anything survives once the container is gone.

The proof uses a second Managed Agents session. She waits until the first container has exited, then creates a new session that asks the agent what it remembers. The recall should appear in that session's events:

```sh
ant beta:sessions:events list --session-id ...
```

There is also a server-side check, which lists the contents of the memory store that the demo mounts into the container and syncs back:

```sh
ant beta:memory-stores:memories list --memory-store-id "$store" --view full
```

Here `$store` is the memory store's ID, read from `claude-lock.json` as the demo's README shows.